An IT coordinator at a community library is writing a short handout for volunteers who use Claude at the help desk. She plans to mention a security add-on from Bitdefender and wants the exact identifiers of everything it offers, so that the handout matches them letter for letter.

The Bitdefender connector for Claude exposes six tools, and its listing in the Claude marketplace names them as follows:

- `digital-footprint-checker`
- `get-product-details`
- `link-checker`
- `list-products`
- `password-generator`
- `phone-number-checker`

She should note that the count of tools differs from the count of features. The listing describes five features in plain words (Link Checker, Phone Number, Password Generator, Digital Footprint Checker and Product Recommendations), while the tool list has six entries, two of which, `get-product-details` and `list-products`, have "product" in their names.